A network technician at a manufacturer knows that the company's Claude add-in in PowerPoint uses the firm's own Azure endpoint. She is puzzled to see it contacting `claude.ai` anyway and wonders whether it was set up wrongly.

The setup can be correct. In every deployment, Claude for M365 sends feature-flag requests, in which it asks `claude.ai` which features to show. That includes third-party platform deployments on Vertex AI, Bedrock, Azure, or a gateway.

Each request includes the device identifier and the Office app. When the user is signed in to Office, it also includes the Entra ID tenant ID. With a Claude account sign-in, it additionally includes the user's email address, account ID, and organization ID. For her Azure deployment, the values to expect are the device identifier, the Office app, and the tenant ID for users signed in to Office.